Marcus was told he could now manage Claude's Slack settings, but **Organization settings** shows him nothing new. His Owner, on the Enterprise plan, created a custom role with the **Claude Tag Admin** permission, which allows administering Claude Tag without the Owner role, and assigned it to a group that includes him.

One step is missing. Custom roles apply only to members whose role type is **Custom**. The Owner opens the **Members** page at `claude.ai/admin-settings/members` and changes Marcus's role to **Custom**. If member roles are managed through the company's identity provider, the change is made in the identity provider instead. The change takes an Admin off the built-in Admin role.

After that, Marcus can open **Claude Tag** under **Products** in **Organization settings**. If it isn't listed for him yet, he should refresh the page.